If a model generates 300 tokens in response to a Claude Messages API request, 300 tokens are counted against the output rate limit, however large the request's `max_tokens` value was (`maxTokens` in Java and PHP, `MaxTokens` in C# and Go). Counting happens in real time and covers generated tokens alone, which is why a higher setting costs nothing in rate limit terms. The limit that works this way is OTPM, output tokens per minute.